**The `mcp_tool_listing` block**

`mcp_tool_listing` is a block that opens a Messages API response when the API asks a Model Context Protocol (MCP) server for its tools while producing that response. It appears with the MCP connector's `mcp-client-2026-09-15` or `mcp-client-2026-11-21` beta header, once per server asked. Its fields are `type`, `mcp_server_name` and `tools`, whose entries have `name`, `description` and `input_schema`.

```json
{
  "type": "mcp_tool_listing",
  "mcp_server_name": "example-mcp",
  "tools": [
    {
      "name": "echo",
      "description": "Returns the text it receives.",
      "input_schema": {
        "type": "object",
        "properties": { "text": { "type": "string" } },
        "required": ["text"]
      }
    }
  ]
}
```